**The TRES `matchApAr` mutation and its arguments**

`matchApAr` is the TRES mutation that matches a sub-transaction to an ERP invoice or bill. The `tres-invoice-bill-matching` skill in the TRES Finance plugin for Claude Code documents it this way:

```graphql
mutation Match($entityType: String!, $matches: [SubTxMatchInput]!) {
  matchApAr(entityType: $entityType, matches: $matches) {
    results { subTxId entityId depositAccountId }
  }
}
```

According to the skill, `entityType` must be lowercase, either `"invoice"` or `"bill"`, and uppercase values are rejected with `Invalid entity_type`. In each `SubTxMatchInput`, `subTxId` is a string (for example `"4548595830"`) and `depositAccountId` is an integer, the ERP integration account id.